**I'm new to this. One of our services is only reachable internally, but nothing in the repository says so. Can I tell Claude Security that?**

Yes. Claude Security (in beta on Enterprise plans) lets you add context that the code itself can't show. You can tell Claude how your code is deployed, who can reach it, and which risks you have already accepted. Your internal-only service falls under who can reach the code. Each project stores this information in its threat model, and Claude relies on that threat model for two decisions: what to flag, and how to rate what it flags. Severity depends on how exploitable an issue is in your codebase, so deployment details are relevant input.